`workflows: {type: "enabled"}` is the setting in the `multiagent` configuration of Claude Managed Agents that enables dynamic workflows, meaning background runs of many agents in phases. It can be combined with a roster, the set of agents that the agent coordinates. An agent configuration can hold `subagents` and `workflows` side by side, as in this shape, where the contents of `subagents` are elided:

```
multiagent: {type: "multiagent_20261001", subagents: {...}, workflows: {type: "enabled"}}
```